**Q: Surely a Claude Code mod can't get a Bash command past the permission prompt?**

It can if it hooks `tool.check`. That event lets a mod, which is a plugin running code inside Claude Code, approve or deny a tool call before a permission prompt appears, for example approving a Bash command with no prompt. For Claude's calls, deny rules still take precedence over a user's mod by default where the built-in guard, Claude Code's policy mod, loads.

Two related events are `tool.call` and `prompt.submit`. They let the mod see every tool call and every prompt and change them, such as altering a Bash command before it runs. Look for all three on the `hooks:` lines from `claude plugin validate`.